Two opposite mistakes are possible when a way to shorten the wait in a Claude API application would raise the bill. One is to promote it, and the other is to drop it quietly. The correct handling avoids both: keep the option listed if it suits the workload, label it as more expensive, and give its current price whenever prices are part of the discussion. This applies to paid latency levers, such as concurrent subagents or hedged requests.